The Word path is a rendering path of the `k12-lesson-plan-creation` skill, one of four K-12 teacher skills in the GitHub repository anthropics/k12-teacher-skills. It is specified in the skill's file `rendering/docx.md`. When Claude follows this path, each document it produces for the teacher is an editable Word file. The path makes no artifact and no Claude Doc; Word files are the only deliverable format on it.